When a comprehensive equity research initiation report has to be assembled, Anthropic's anthropics/financial-services repository on GitHub supplies a structure to follow. That structure lives in the equity-research vertical plugin, in a skill named initiating-coverage. The full path is `plugins/vertical-plugins/equity-research/skills/initiating-coverage/assets/report-template.md`, and the document's title is "Equity Research Initiation Report Template". Its opening lines say to use it "as a guide when constructing the final report document."